**Spot the bug: four slips in a Go search result block for the Claude API**

The draft below tries to give Claude a retrieved gardening tip as a `search_result` block, the Claude API block for text that an application looked up, with citations turned on. It targets the Anthropic Go SDK and contains four slips.

```go
// Broken draft
msg := anthropic.NewUserMessage(
    anthropic.SearchResultBlockParam{
        Source:    "https://garden.example.com/tomatoes",
        Title:     "Tomato care",
        Content:   "Water at the base of the plant in the morning.",
        Citations: true,
    },
    anthropic.NewTextBlock("When should I water tomatoes?"),
)
```

1. **The union is missing.** The struct reaches `anthropic.NewUserMessage` inside an `anthropic.ContentBlockParamUnion`, through its `OfSearchResult` variant.
2. **The pointer is missing.** `OfSearchResult` wraps a pointer to `anthropic.SearchResultBlockParam`, so the literal needs `&`.
3. **`Content` has the wrong type.** `Source` and `Title` are correct as plain strings, but `Content` takes a `[]anthropic.TextBlockParam` slice.
4. **`Citations` has the wrong type.** The field takes an `anthropic.CitationsConfigParam` struct, and citations are turned on by setting its `Enabled` to `anthropic.Bool(true)`. The draft did choose the right location, since the setting belongs on the search result block itself.

The repaired message keeps the text block with the question unchanged, beside the wrapped search result:

```go
msg := anthropic.NewUserMessage(
    anthropic.ContentBlockParamUnion{OfSearchResult: &anthropic.SearchResultBlockParam{
        Source:    "https://garden.example.com/tomatoes",
        Title:     "Tomato care",
        Content:   []anthropic.TextBlockParam{{Text: "Water at the base of the plant in the morning."}},
        Citations: anthropic.CitationsConfigParam{Enabled: anthropic.Bool(true)},
    }},
    anthropic.NewTextBlock("When should I water tomatoes?"),
)
```